**First agent project here. My function ran and I have its output. How do I get it back to Claude when I'm using a message thread?**

Put the output in `tool_result` blocks inside a `user` message, and continue from the response that contained the `tool_use`. Message threads are a Claude API beta that stores the conversation, so Claude's tool call is already on the server. Don't place that previous response at the start of `messages`, because doing so returns an error. Leave `tools` out as well. In Python, `response` is the reply with the `tool_use`, and `tool_results` is your list of `tool_result` blocks:

```python
response = client.beta.messages.create(
    model="claude-opus-5-6",
    max_tokens=1024,
    messages=[{"role": "user", "content": tool_results}],
    thread={"type": "continue", "previous_message_id": response.id},
    betas=["message-threads-2026-08-12"],
)
```